**How to read a code execution response from the Claude API**

The code execution tool lets Claude run code in a sandboxed container on Anthropic's servers. A response that uses it is a sequence of interleaved text and tool blocks, and handling it means branching on each block's type.

1. Treat `text` blocks as Claude's explanation. These are the parts written in prose.
2. Use `server_tool_use` blocks to see what Claude is doing, as distinct from what came back.
3. For every `bash_code_execution_tool_result` block, look at `return_code`. The block carries the output of the executed code, and that field says whether the run succeeded or failed.
4. Read the outcome of file operations, such as creating, viewing or editing a file, from `text_editor_code_execution_tool_result` blocks.
5. If a later request should continue with the same files, take `container.id` from the response and pass it along with that request. Reusing the container keeps files in place, and it keeps Python variables as well when programmatic tool calling is used (the mode in which Claude calls tools from a script running in the container).
6. Before saving a downloaded file locally, reduce its name to the final path component and put it in a directory reserved for output. In Python:

```python
import os

OUTPUT_DIR = "outputs"
safe_name = os.path.basename(filename)
destination = os.path.join(OUTPUT_DIR, safe_name)
```

The last step blocks path traversal attacks, in which a name such as `../../config` would send the write outside the folder you intended. In JavaScript or TypeScript, `path.basename()` does the same job.